**Q: One of our Slack channels shows "Inherit" for Claude Tag's guest setting. I want Claude working in just that channel. Do I change the workspace value?**

Change it on the channel's own page instead. **Inherit** means the channel has no value of its own for **How should Claude work in channels with guests**, so it takes the value from its workspace or from the **Slack** page.

The setting applies to every guest channel its scope covers, so a change at the workspace level would reach all of that workspace's guest channels that inherit from it. Open the channel's page under **Claude's access > Channels**, go to the **Advanced** tab, and set the value in the **Access** group. Only an organization Owner can return it to **Inherit** later.